Owning fifty percent (50%) or more of an entity's outstanding shares is one of three ways to meet the test that groups related legal entities into a single Contributor to Claude for Legal. The other two are beneficial ownership of the entity and the direct or indirect power, by contract or otherwise, to cause its direction or management. Anthropic's Individual Contributor License Agreement v2.2 for the project gives this as its definition of "control."